**Handling thinking blocks: four rules and their reasons**

A `thinking` block returned by the Claude API has text and a `signature`. The text is empty by default, and the `signature` carries the reasoning. On models with preserved thinking (currently Claude Fable 5.2, Claude Mythos 5.2, Claude Fable 5.1, Claude Mythos 5.1, Opus 5.5+, Sonnet 5.5+ and Claude Haiku 5.5), the signature also records the conversation that produced the block, and the API requires a match when the transcript is replayed.

**An empty block is not disposable.** A serializer that skips blocks with empty `thinking` text is filtering thinking blocks, whatever its author intended. Code that filters or reorders `thinking` or `redacted_thinking` blocks is a source of breaks. The blocks that remain must form a contiguous window of the original sequence: dropping from the front, the back or both is accepted, while a removal from the middle or a reorder fails the block after the gap.

**The block must come back unmodified.** A modified thinking block is its own 400 error. A storage layer that cuts the text to a column width, or re-wraps its lines, produces a block that fails the request on replay.

**Recovery must leave a trace.** Some harnesses catch a 400, strip the `thinking` blocks and send the request again. When nothing records that step, the harness contains a hidden edit, and an audit should look for it in retry code.

**A block belongs to one conversation.** Replaying it under another conversation can fail, because the history around it differs from the one that it recorded. Shared session keys and multiplexed users are two ways for this to happen, as when two browser tabs hold separate chats under one key.